**Q: I learned that thinking on the Claude API always means setting `budget_tokens`. Is that still the only way?**

It is one of two modes. Thinking means Claude works through a problem in thinking blocks before it writes its answer. The mode you learned is extended thinking, the manual option, in which you set a fixed thinking token budget with `budget_tokens` on each request. The other mode is adaptive thinking, where Claude decides for each request whether to think and how much.

A separate option is turning off thinking, which gives you an answer with no up-front thinking. That option is not universal: it is possible only on the models that allow it.